A drop in the top-10 retrieval failure rate from 12.85% to 4.74% separated baseline RAG from the strongest pipeline in the Claude Cookbook's contextual retrieval guide, published September 13, 2024. Over 248 queries against codebases, that pipeline scored 92.15% for the top 5 results (Pass@5), 95.26% for the top 10 and 97.45% for the top 20. No other tested approach scored as high. The pipeline behind these figures combined contextual embeddings with Cohere reranking, and it was built without the BM25 hybrid search.